Jae, who runs internal training, has been encouraging colleagues to pass their Claude sessions to one another as worked examples, and he gauges uptake with a monthly survey that few people answer. Anthropic's Compliance API offers a direct count. Session sharing is logged as `session_share_created` when a share is made, `session_share_accessed` when one is accessed, and `session_share_revoked` when one is revoked.

```
GET /v1/compliance/activities?activity_types[]=session_share_created&activity_types[]=session_share_accessed
```

Comparing the two totals shows him how often shares are accessed relative to how often they are made. Jae also asked an org admin to change how a plugin is installed for the course. That action has its own type in the feed, `plugin_installation_preference_updated`, which records an org admin changing the installation preference for a plugin, so he can check for it without chasing the admin.